**Q: I want to sketch out an onboarding flow to show my team before anyone builds it. Should I ask Claude Code for a normal artifact page, or is there something better?**

Use the `/design` command. It's the choice in Claude Code when you want to mock up a UI, a screen flow, a landing page, or a poster rather than build a page. Give it a brief describing the onboarding screens, and Claude drafts them as artboards on a single canvas, published as a Claude Design artifact. You need Claude Code v2.1.265 or later and a session where artifacts are available. On Team and Enterprise plans, the Design template must be turned on for your organization.